**I've picked Vertex AI as the provider in Claude Desktop and filled in my credentials. Am I done?**

One step remains: adding a model. In Claude Desktop's configuration window (Developer → Configure Third-Party Inference…), go to **Models** and create at least one **Model list** entry. The value to enter is the publisher model ID of a Claude model that has been enabled for your Google Cloud project. Models get enabled in Model Garden, the part of the Google Cloud console where each model has its own card with an Enable button. This applies when you configure Claude Desktop by hand for Google Cloud's Agent Platform, the Google managed Claude service.